Two founders of a farmers' market directory disagree about where to host an agent that refreshes vendor listings every Saturday morning. One prefers calling Anthropic directly, the other wants to stay inside the AWS account they already pay for, and both worry that recurring runs might tie them to a single model.

Scheduled deployments in Claude Managed Agents, which start an agent's sessions on a cron schedule, leave both choices open. They are available on the Claude API, on Claude Platform on AWS, and on Claude Models on Google Cloud (Anthropic managed). Through the Managed Agents API they cover all models. The status is beta everywhere, whichever model or platform the founders pick, and the required beta header is `managed-agents-2026-04-01`.